The MCP Scientific Computing Interest Group lists arrays and numerical datasets among its in-scope topics. The topic concerns how the Model Context Protocol (MCP) conveys arrays, tensors, tabular data, and datasets that are too large for a model's context. It also covers how such payloads are referenced and how they are passed to tools.